"Engineers spend their day directing and reviewing instead of typing," said CEO Yoni Assia, "and we were able to do a full rebuild in months instead of years." He was describing a project in which a small team of engineers working alongside Claude delivered a full replacement app on schedule, with Claude Opus 4.8 used for most of the new code. The project was etoro's 2026 mobile app rebuild on React Native, which Assia rated as etoro's best app.